**Bear, Base and Bull Compared: The dcf-model Skill's Three Cases**

Anthropic's dcf-model skill, published in the financial-services GitHub repository, has Claude build each discounted cash flow (DCF) model with three scenarios. They differ along five assumptions: revenue growth, margins, the weighted average cost of capital (WACC), terminal growth and capital expenditure (CapEx).

| Assumption | Bear | Base | Bull |
|---|---|---|---|
| Revenue growth | Conservative, low end of historical range | Consensus or management guidance | Optimistic, high end of projections |
| Margins | Compression or no expansion | Moderate expansion based on operating leverage | Significant expansion |
| WACC | Higher (risk premium increase) | Current market-implied | Lower (reduced risk premium) |
| Terminal growth | Lower | GDP-aligned, 2.5-3.0% | Higher, 3.5-5.0% |
| CapEx | Higher | Standard | Reduced intensity |

The reference point for revenue changes from case to case. Bear looks to the company's historical range, Base to consensus or guidance, and Bull to the top of projections.

Switching among the cases depends on a selector cell that holds 1, 2 or 3. The skill prohibits nested IF formulas scattered through the model and calls for a consolidation column, which pulls the chosen scenario's values with INDEX or OFFSET. The recommended pattern is:

```
=INDEX(B10:D10, 1, $B$6)
```

In that formula `B10:D10` holds the Bear, Base and Bull values, `1` is the row offset and `$B$6` is the selector. Projections then point at the consolidation column. Year 1 revenue, for instance, is `=D29*(1+$E$10)`, where `$E$10` is the consolidated Year 1 growth rate. According to the skill, centralizing scenario logic this way makes the model easier to audit and maintain.